Three lines is the length limit for a comment on a non-public symbol in the Anthropic SDK for TypeScript, and a reviewer reports a longer one as Important. A comment that merely repeats what the code says gets the same treatment. Both conditions are stated in one rule of REVIEW.md, the review instructions file of the anthropics/anthropic-sdk-typescript GitHub repository.